Default encryption on an Enterprise Frontier Safeguards (EFS, in beta) customer-owned storage bucket in Amazon S3 uses a KMS key created for that bucket. The bucket refers to the key by its key ARN and has S3 Bucket Key on. The setup file from the Claude Console makes the key single-region, turns rotation on, and leaves administration to your account; neither Anthropic nor the IAM roles appear in the key policy. This key isn't the customer-managed key that you attach to a workspace.